**Q: I was told `/install-github-app`, `/mcp` and `/model` are all blocked in Claude Code background sessions. Still true?**

That describes v2.1.208 specifically. In Claude Code v2.1.208, `/install-github-app`, the `/mcp` settings list and its authentication actions were refused in a background session, with a message naming the alternative. v2.1.213 allowed them while a terminal is attached and refused them only when nobody is attached. In v2.1.216, running `/install-github-app` or the `/mcp` settings list unattached began showing the session under `Needs input` in agent view, which is in research preview.

The `/model` restriction existed in v2.1.208 only. In that version the `/model` picker was refused the same way, and a typed `/model <name>` switched only that session instead of also saving your default model.